# Walkthrough: sending a report and a chart to the Claude Messages API

A developer wants Claude to compare meeting notes with a chart. Both fit in the `messages` array of a `POST /v1/messages` request as content blocks of one `user` message.

```json
[
  {
    "role": "user",
    "content": [
      {
        "type": "document",
        "source": {"type": "text", "media_type": "text/plain", "data": "Sales rose in March."},
        "title": "March meeting notes",
        "context": "Written by the regional team.",
        "citations": {"enabled": true}
      },
      {
        "type": "image",
        "source": {"type": "url", "url": "https://example.com/chart.png"},
        "transformations": {}
      },
      {"type": "text", "text": "Does the chart agree with the notes?"}
    ]
  }
]
```

The notes are plain text, so the document uses the `"text"` source with `media_type: "text/plain"`. Four other sources were available. A PDF can travel as base64 `data` with `media_type: "application/pdf"` or as a `"url"` source, and a `"file"` source refers to a `file_id`. The `"content"` source takes either a string or an array of text and image blocks.

Three of the document's optional fields are filled in. The `title` must have 1 to 500 characters, `context` must have at least one character, and `citations` is an object whose `enabled` boolean is itself optional. The fourth optional field, `cache_control`, is unused here.

On the image block, `"transformations": {}` changes nothing and could be deleted, because an empty object is equivalent to omitting the field. The object configures what the server does to the image before the model observes it. Each key, such as `oversized_image`, names a condition, its value selects the transformation, and any omitted key keeps its default behavior.